A tool's `description` is one of the fields that the Claude API's tool search tool examines when Claude looks for deferred tools, those marked `defer_loading: true`. Putting common keywords in it improves discoverability. With the regex variant, `tool_search_tool_regex_20251119`, Claude models that support tool search, such as `claude-opus-5-5`, use broad patterns like `".*weather.*"` and not exact matches. A description reading "Get current weather for a location" contains that everyday word, so the pattern matches it.